Local schema validation in the Claude Java SDK checks a class-derived structured outputs schema without sending a request. Its coverage of constraints is partial: it confirms that no unsupported constraint keywords are used, but it doesn't validate the values given to constraints. An unsupported `"format"` value might therefore pass locally and still cause a remote error, since the Claude API validates the JSON schema too when it receives the request.